# How to block external browsing in the Claude Code desktop app

These steps are for an administrator who deploys managed settings, the organization-controlled settings for Claude Code. The result is a Browser pane in which neither people nor Claude can visit external sites, while localhost dev server previews in the Code tab continue to work. Only the desktop app is affected, because the terminal CLI ignores the key.

**1. Add the key to `managed-settings.json`.**

```json
{
  "disableBrowserExternalNavigation": true
}
```

Write an unquoted JSON Boolean. The desktop app acts only on `true`. A value of `false` keeps external browsing on, which is also what happens when the key is unset. Any other value is ignored, and a non-Boolean such as the string `"true"` or the number `1` logs a warning as well.

**2. Check whether the computer already receives managed settings.** If it gets no other Claude Code managed settings, the settings you create should also set `parentSettingsBehavior` to `"merge"`:

```json
{
  "disableBrowserExternalNavigation": true,
  "parentSettingsBehavior": "merge"
}
```

**3. Plan for WSL on Windows.** Creating a managed settings file on a Windows computer takes WSL sessions away from users until you allow them, so allow them as part of the same rollout if people depend on WSL.

**4. Tell SSH and WSL users what changes.** In those sessions the Browser pane still opens HTML previews, but the previews run no scripts. The Files pane opens HTML files as code, a behavior that needs Claude Desktop v7.37095.0 or later.